Each month a finance analyst at a design agency adds up Claude spending by asking team leads what their people used. The total never matches what she expects, because some of the spending doesn't belong to any one person with a seat.

The Claude API's Get Cost By Dimension endpoint, currently in beta, removes that guesswork. It returns the organization's cost in USD across a date range, broken out by dimensions such as model or product. It includes all cost, whether or not the cost is attributable to a seat user.

```
GET /v1/organizations/analytics/cost?starting_at=2026-03-01T00:00:00Z&ending_at=2026-04-01T00:00:00Z&group_by[]=product
```

This request breaks March's cost out by product. She needs an API key with the `read:analytics` scope or an Admin API key. Organizations with HIPAA readiness enabled can't use the endpoint and receive a 400 error.